**Block all desktop extensions**, the Enterprise beta control that turns off local MCP server extensions in Claude Desktop 4.29.0 or later, can be undone in two ways from **Organization settings > Connectors**:

* To allow the extensions on the organization's allowlist, select **Allow only the extensions on the list**.
* To allow any extension, turn off the **Limit the desktop extensions that your team can install on their desktop.** toggle, and then select **Allow any extension** in the **Allow any desktop extension?** dialog.